A procurement analyst joins a company that uses Claude on an Enterprise plan. At home, on her personal account, she relies on bundles of instructions and scripts that Claude loads for set tasks, but in the work account she can't find them anywhere.

These bundles are skills, and on Team and Enterprise plans they depend on organization settings. Two things must be on for the organization: **Cloud code execution and file creation**, and the switch for plugins and skills. A member who can't find skills should ask an Owner to turn on both under **Policy** in **Organization settings** (https://claude.ai/admin-settings/skills?tab=policy). Enterprise adds one more condition: if the analyst has custom roles, at least one of those roles must also include **Code execution and file creation**, so her roles are worth checking as well.